**No script appears, only individual tool calls**

While watching a session on a self-hosted Claude Managed Agents server, you might expect the agent to write a script for its tool calls and see it invoke each tool directly instead. That's the normal pattern on your own server for async tools. One exception limits their use: servers that send model calls through a model gateway, or to Amazon Bedrock in AWS GovCloud, should have their sessions created with async tools left out.